Eight lab groups report to a research director, and he can support only a few of them in the first trial of a new AI tool. He has to decide who goes first.

Anthropic's Claude Science adoption roadmap advises identifying 2–3 champion groups, the teams that use the product first, in computational biology or bioinformatics. It calls those fields the natural starting point. Each pilot team should have a motivated lead who is already pushing on AI, and its work should be analysis-heavy and standard-shape.

The director may worry that bench scientists will be left behind. The roadmap reports that the early-access pattern at Anthropic is that wet-lab scientists and PIs (principal investigators) follow quickly once they see a colleague run an analysis they could not have run themselves. During the pilot phase, it expects them to join behind the computational leads.